"A mental model shift from writing code to directing an AI team" is how Drew Garner, SVP of AI & Data Platform at Smartsheet, described the change that Claude Code was central to in his company's engineering group. Work spanning architecture planning, implementation and code review, plus merge request processing and accessibility remediation, was assigned to nine agents. The team's structure for this is its 9-agent SDLC (software development lifecycle) template.